`mcpServers` and `allowedTools` are the two `query` options used to call a custom tool in the Claude Agent SDK; Python spells them `mcp_servers` and `allowed_tools`. The first receives the in-process MCP server that wraps your tools, created with `createSdkMcpServer` or `create_sdk_mcp_server`. The second lists the tool's fully qualified name, in the form `mcp__{server_name}__{tool_name}`, which pre-approves its calls. In this TypeScript example, `weatherServer` is a server holding a `get_temperature` tool:

```typescript
options: {
  mcpServers: { weather: weatherServer },
  allowedTools: ["mcp__weather__get_temperature"]
}
```